**I opened CLAUDE.md through `/memory` and my Claude Code session disappeared behind Vim. My coworker says she keeps chatting with Claude while she edits hers. Why the difference?**

It comes down to the type of editor. `/memory` in Claude Code opens the selected file in your editor. A terminal editor like Vim takes over the terminal, so you get the session back only after you exit the editor. A GUI editor like VS Code opens the file in its own window, which leaves the session usable while the file is open. Your coworker is most likely using a GUI editor. To return to your session, quit Vim.